Methods under `client.Beta` in the Anthropic C# SDK include those for Claude Managed Agents, and each attaches the beta header on its own, so application code never sets it. Their types sit in a namespace named after the resource: `client.Beta.Vaults` pairs with `Anthropic.Models.Beta.Vaults`. Code that sets up an agent and an environment therefore imports two namespaces.

```csharp
using Anthropic.Models.Beta.Agents;
using Anthropic.Models.Beta.Environments;
```

For a binding you haven't seen, check the SDK repository instead of guessing its name.